**Q: A smaller Claude model is cheaper per token, so it's cheaper overall. What am I missing?**

The unit that matters more is cost per completed task, which can diverge significantly from cost per token. A frontier model that solves a difficult problem efficiently often costs less per task than a smaller model struggling through it. Better judgment makes it more likely to finish in one careful pass with fewer follow-up prompts and less redirection.

Suppose you're analyzing last quarter's customer churn. A smaller model at a high effort setting finds patterns but misses that pricing changed mid-quarter, so you have to clarify and get a revision. A frontier model at medium effort recognizes the pricing context and adjusts. Fewer rounds mean a lower cost per task, despite the higher per-token price.